**Whether and when: how a response directs the Java client's next attempt**

After a failed Claude API request, the Anthropic Java SDK has to settle whether to try again and how long to pause first. The status code normally answers the first question, with 408, 409, 429 and 5xx counting as retryable, but a header set to `true` or `false` can overrule it, and that header is `x-should-retry`. The pause is a short exponential backoff unless the response names a waiting time in the `retry-after` header.